A signed "copyright disclaimer" may be needed when a developer releases a program under GPLv3. If necessary, someone who works as a programmer should obtain it from their employer, and someone with a school should obtain it from the school. The recommendation appears in the closing appendix of the GNU General Public License version 3, the license that Anthropic's anthropics/skills repository prints in full for FFmpeg 7.0.2.